The command-development skill in the plugin-dev plugin (GitHub repository anthropics/claude-plugins-official) marks one point as important for anyone writing a Claude Code slash command. The body of the command is written as instructions for Claude, which the skill calls agent consumption, and not as a message addressed to the user. In the skill's words: "Commands tell Claude what to do, not tell users what will happen." Its examples follow this rule with imperative lines such as "Review the code in this repository for:" and "Provide specific feedback with file and line references."